Three needs point a Zoom developer toward a Node.js backend built on Rivet: keeping event-driven workflows and API calls together in one service, writing less custom boilerplate for OAuth and webhooks, and combining several Zoom surfaces (Team Chat, Meetings, Users, Phone, Video SDK API). These are the "When to Use" conditions of the Rivet Event-Driven API Orchestrator, a use-case guide in the Zoom plugin for Claude in the anthropics/knowledge-work-plugins repository.